Captions for a documentary studio's films get a first draft from Claude. The studio uses Claude Models on Google Cloud (Google managed), and the Go developer has been given a project ID, a region and a credentials value, with no hint about where each one goes.

The Anthropic Go SDK handles the Google-managed offering in its `vertex` package:

```go
import "github.com/anthropics/anthropic-sdk-go/v2/vertex"
```

Two functions are available, and they share their first three arguments: a context, the region, then the project ID.

- `vertex.WithGoogleAuth(ctx, region, projectID)` takes those three and nothing more.
- `vertex.WithCredentials(ctx, region, projectID, creds)` adds credentials as a fourth argument.

With credentials already in hand, this developer uses `vertex.WithCredentials`. The Anthropic-managed Google Cloud offering is separate and uses the beta `googlecloud` package.